Checking an onchain answer against a block explorer depends on having the precise values to look up. One Claude connector's listing addresses this directly: "Results preserve exact addresses, hashes, amounts, and timestamps so you can verify them on Etherscan." The statement belongs to the marketplace listing of the Etherscan connector, which gives Claude read-only access to blockchain data.